# Pilot checklist: one Mac first for Claude Desktop v7.37095.0

The Claude Desktop release of 2026-11-24 came with advice to test plugin hooks on one Mac before other computers updated. This checklist uses that pilot Mac to check the release's other changes that Mac users would see.

- [ ] **Exercise every plugin hook.** The way plugin hooks run on macOS changed in Cowork and Chat, and in the Code tab of third-party (3P) deployments. Repeat the actions people do daily and note any that a hook now blocks, because some hooks could block actions they didn't block before.

- [ ] **Look for plugin name clashes (3P).** Compare the names in the system `org-plugins` directory with the plugins people installed themselves. When the names match, Cowork and Chat load only the `org-plugins` one, so the person's own plugin isn't loaded.

- [ ] **Decide who controls updates (3P).** On a Mac where Claude was installed from the PKG of v7.37095.0 or a later release, standard users get updates without an administrator prompt. Holding computers back from updates means setting `disableAutoUpdates`.

- [ ] **Check the configuration server (3P).** Where a configuration server is in use, it must send `disableAutoUpdates` as well.

- [ ] **Update help desk notes on video.** The release removed picture-in-picture for videos in pages that the app shows, the built-in browser among them. A report that the option is missing describes intended behavior.